After a sign-up fails halfway, the backend of a crossword-puzzle generator marks the publisher as "maybe connected" and schedules a cleanup job. Its author isn't sure what state such a failure leaves behind, or which server reported it.

With linked billing, in beta on Claude Platform, errors sort by stage. While a customer is being linked, they come from `auth.claude.com` and reach the app by one of two routes: the redirect URI or the code exchange. While a customer is being billed, they come from the Claude API.

The linking stage has a firm outcome. A connection is the record that ties a customer's Claude organization to one of the app's user profiles, and a linking error means that no connection was made. The "maybe connected" state can go: the failed attempt is recorded as not linked, and billing errors get their own handler.